**`fallback_has_prefill_claim: true` in a beta Messages API refusal**

`stop_details.fallback_has_prefill_claim` says whether the accompanying `fallback_credit_token` may be redeemed with the appended-assistant retry form in Claude's beta Messages API. It is set only when that token is present. A value of `true` means: resend the same request body plus one appended `assistant` message whose content is the response's `content`, with trailing whitespace stripped from the final text block and unpaired `tool_use` blocks omitted, and attach the token. Should that retry get a 400 despite `true`, resend the original request body with the token.